**Custom signaling between participants in a Zoom Video SDK web session**

Custom signals between participants in the Zoom Video SDK for Web travel over the command channel, and setting it up depends on order. Joining comes first: only once `client.join()` has been called should the app fetch the channel's client and register its listeners, according to the Zoom plugin's video-sdk/web skill. Registering them before join is the wrong sequence. A developer who reaches for `getCmdChannel()` has the wrong name, because the accessor on Web is `getCommandClient()`.